Extracting several archives into a single folder can lose data when identically named files overwrite one another, which is why every ZIP file from a Claude data export should get a folder to itself. Multiple ZIPs can appear for two reasons: a large export may divide the artifact list into parts, and some newer chats may be packaged separately. Those separately packaged chats may have long tool results trimmed and some details omitted.